**Q: Okay, I've got a `ShoppingAgent` object from the commerce-agents repo. What does my server have to do to handle one customer message and stream it back?**

With `shopping_agent_runtime` in anthropics/commerce-agents, your host keeps one `ShoppingSessionState()` per session, which holds provenance and cart state. It creates a `ShoppingSessionContext` with the session and user IDs, iterates over `stream_turn`, and converts each event with `to_sse` before sending it. After the reply, it calls `update_memory`, whose extraction runs on `memory_model`.

```python
from commerce_common.streaming import to_sse
from shopping_agent import ShoppingSessionContext, ShoppingSessionState

state = ShoppingSessionState()                # keep per session
session = ShoppingSessionContext(session_id=sid, user_id=uid)
async for event in agent.stream_turn(messages, session, state):
    send(to_sse(event))
await agent.update_memory(messages, session)  # after the reply
```

Here `agent` is your `ShoppingAgent`, and `messages` is the conversation so far, ending with the user's message.